Priya corrected a setting on her Cloud Storage bucket two days ago, yet the region still isn't applying that bucket for Claude on Google Cloud's Agent Platform. She administers cloud infrastructure for a publishing house and has been waiting for the problem to clear by itself.

The Claude API's Get Google-Managed Project Data Controls endpoint explains the stall. It is `GET /v1/organizations/providers/google/projects/{project_number}/data_controls`, a beta endpoint that needs `anthropic-beta: google-managed-data-controls-2026-09-01` and a project her organization has proved it owns.

If the region's entry in the enabled `storage` control's `status` map has `type` `failed`, the region stopped retrying verification before the configured bucket passed. Its `failed_checks` array lists the checks that the last reported verification attempt failed. To restart verification, Priya sends the region a bucket again by updating the project's data controls. It can be the same bucket, so she has no need to create a new one.